**Code review: a coding agent that rewrites its stored history**

This review covers an agent on the Claude API running Claude Opus 5.5, a model with preserved thinking. On such models, a thinking block can become invalid when something sent before it changes, and the request can then get a 400 error. Four changes are requested.

**Truncating old test output.** The patch cuts long `tool_result` content after ten turns. That content has already gone to the API, and shortening it now makes all later thinking invalid. Trim the output before its first send.

**Recompressing screenshots.** Re-encoding an image that was already sent has the same effect as truncation. Downscale each screenshot once, ahead of the request that first includes it.

**Blanking stale results.** The goal of freeing context is reasonable, but client code should not do the clearing. Context editing handles it: send `context_management` with an edit whose type is `clear_tool_uses_20250919`, plus the beta header `context-management-2025-06-27`. Images inside the cleared tool results are covered as well.

**Filtering out spent reminders.** The patch drops system messages marked `clear_at: "next_user_message"` once they have expired. The API already stops showing such a message to Claude when the next user message arrives, so the filter is unnecessary for that purpose, and removing the message invalidates the thinking after it. Retain each one word for word, unless it contains something that must be deleted.

The author proposed avoiding the filter by dropping the `mid-conversation-system-clear-at-2026-08-21` beta header and sending plain system messages. That is allowed, but plain reminders never clear and must also stay in place, so they would stack up turn after turn.